**`pluginTrustMessage`**

`pluginTrustMessage` is a Claude Code managed setting whose text is appended to the trust warning in the `/plugin` details pane. The warning's own wording stays as it is. On v2.1.339 or later there is a second place the text appears: users who type `/plugin install` with `name@marketplace` or with a git address see it after the install.